Jun writes the onboarding guide for developers at a game studio that uses a third-party (3P) deployment of Claude Desktop. A new hire reported that the guide's steps for choosing a model in the Code tab no longer matched the screen, and asked where to adjust how hard the model works.

The layout changed in Claude Desktop v2.110.0 (2026-09-15). In 3P deployments, that release switched the Code tab to the standard model picker and made effort its own control, placed beside the model name. On that version a developer chooses the model in the picker and sets the effort level with the separate control next to it. Jun's guide needs to describe these as two controls: the standard picker for the model, and the effort control beside the model name.